**Do and don't: house rules for Claude agent settings**

**Output length**
- *Do* set `max_tokens` to 64,000 when attempts finish with `stop_reason: max_tokens`.
- *Don't* keep a tight cap out of fear of the bill. In Anthropic's internal, directional tests only 7 turns in roughly 18,000 were longer than that, and cost per solved task did not rise.

**Runaway runs**
- *Do* set a Claude Managed Agents session budget when a handful of runs in an agent loop are very costly. The amount is in cents, so "500" means $5.
- *Don't* stop there. Add a workspace spend limit, which backstops every cost lever, both those that keep quality and those that trade it.

**Effort**
- *Do* try lower effort on the current model when quality is fine and cost is the complaint.
- *Don't* jump to another model after lowering effort hurts quality. Restore effort first. If it was never lowered, try the next tier up at that model's default effort.

**Advisors**
- *Do* consider an advisor, a second model that the working model can consult, when a lower-cost model gets stuck on hard decisions only.
- *Don't* adopt one on faith. It can help only when it is consulted, so measure the consult rate, and find out what the advisor's model costs alone at low effort.

**Context editing**
- *Do* trim unneeded tokens; token hygiene lowers spend without lowering quality.
- *Don't* book context editing as a sure saving. It belongs to token hygiene, yet it cost more than it saved on the short run Anthropic measured and made no difference on the long one.